A managing director is forwarded a one-page deal briefing with no covering note. He wants to know which period it covers, where the numbers came from and when it was made.

On a slide built by the funding-digest skill in the S&P Global plugin, the footer line answers all three. It is small text in medium gray and follows this template:

"Deal Flow Digest · [Period] · Sources: S&P Global Capital IQ · Generated [Date]"

`[Period]` stands for the span that the digest covers and `[Date]` for the generation date. The line names S&P Global Capital IQ as the data source. In the layout it sits above the skill's mandatory AI disclaimer, "Analysis is AI-generated — please confirm all outputs", which is a separate footer element.